Aiko, a frontend developer, wrote personal rules for Claude's safety review in her `~/.claude/settings.json`. They work when she codes in Claude Desktop on 3P, but a task in the Claude tab behaves as if they didn't exist.

Her rules are `autoMode` entries, which tune the Auto mode classifier that blocks actions it judges risky. The two kinds of session read them from different places:

- **Tasks** read the Claude Code managed settings on the device. They don't get `autoMode` entries from server-managed settings or from the user's `~/.claude/settings.json`.
- **Local Code sessions** read the device's managed settings too, unless server-managed settings or a Claude apps gateway's `code` settings take priority. They also read `autoMode` entries from the user's own file.

Her administrator can reach tasks through the device's managed settings. For her personal entries, Aiko can draft them by running `/auto-mode-setup` in a local Code session.